**`content` and `is_error` on an Inference hooks `tool_result`**

`content` on a `tool_result` block gives the tool's output as text, with multiple parts joined by newlines. Binary parts, images for example, are swapped for placeholder markers, and the raw bytes are never sent in the block. `is_error` reports whether the tool call failed. An AI security server, the HTTPS service that returns verdicts for Inference hooks in Claude Enterprise organizations, reads both fields from the transcript in `messages`.